**Case study: one agent, three hosting requests**

A software vendor has an agent that relies on parallel tool use, Claude's ability to request several tools in one response. Three customers ask to run it on different platforms, and the vendor checks the feature for each.

*Customer 1 uses Amazon Bedrock.* Through the Messages API, parallel tool use has the status Available for all models there. The same holds for Amazon Bedrock (bedrock-runtime), Microsoft Foundry and Claude Models on Google Cloud (Google managed). For these four platforms, the Messages API is the only API listed for parallel tool use. Managed Agents is not listed, so the vendor plans on the Messages API.

*Customer 2 uses Claude Platform on AWS and wants Managed Agents.* That combination is listed, in beta, for all models. The Claude API and Claude Models on Google Cloud (Anthropic managed) have the same beta listing. In Managed Agents, parallel tool use is always on. All three platforms also offer the feature through the Messages API as Available for all models.

*Customer 3 uses the Claude API and wants no more than one tool call per response.* Because Managed Agents keeps the feature on at all times, the vendor chooses the Messages API, where the feature is on by default and can be switched off. The setting sits inside the `tool_choice` object and is not a top-level parameter. In Python:

```python
tool_choice={"type": "auto", "disable_parallel_tool_use": True}
```

With the type `auto`, Claude calls at most one tool per response and can still reply in plain text.